**`sources.model` and `sources.reply_mode`: one shared shape**

`sources.model` and `sources.reply_mode` are two read-only attributes of the `anthropic_beta_claude_tag_slack_workspace` data source in the public-beta Anthropic Terraform provider. Each reports which settings level supplies a setting's value for a connected Slack workspace. Their nested structure is identical: both contain `default`, `slack_channel`, `slack_default`, `slack_grid_channel`, `slack_parent_channel` and `slack_workspace`. Under both attributes, the `default` and `slack_default` members are documented with no nested attributes at all.

```
sources.model.default              # no nested attributes documented
sources.model.slack_default        # no nested attributes documented
sources.reply_mode.default         # no nested attributes documented
sources.reply_mode.slack_default   # no nested attributes documented
```